**Automatic backgrounding of MCP tool calls in Claude Code**

Automatic backgrounding moves a long Model Context Protocol (MCP) tool call out of Claude's way. In Claude Code's main conversation, a call that runs past two minutes becomes a background task. Claude keeps working and receives the result when the call ends. Code Mode follows a different clock: a call made from code waits up to ten minutes before turning into a background task, which gives the code a chance to get the result.